A solo employment lawyer has been pasting draft demand letters into a personal AI account and wonders whether that setup is good enough for client matters. Anthropic suggests that lawyers using Claude first check whether they are on commercial terms, meaning an arrangement with a DPA (a contract on data processing) and the no-training commitment. Anthropic calls this the baseline expectation for legal technology.

Under Anthropic's commercial terms, customer content from Team and Enterprise plans, the Claude Platform and the API is by default not used to train its models. The lawyer should therefore confirm which terms govern the account and whether the work runs through one of those offerings. This is Anthropic's perspective as of June 2026 and not legal advice. The right answer depends on the lawyer's jurisdiction, clients and matters.